`--trust-workspace false` on Claude Code's self-hosted runner had a breaking change in version 2.1.339. Before updating, put the allow rules, folders (as full paths), sandbox hosts and model that sessions need in the host's `settings.json`. The release also changed which variables a wrapper script must pass on. A fixed list now needs these three:

```
SESSION_INGRESS_URL
CLAUDE_RUNNER_API_BASE_URL
CLAUDE_CODE_RUNNER_FORWARDER_ORIGIN
```